**The continuous-endpoint prompt**

"Sample Size Calculation - Continuous Endpoint" is the prompt that Step 4 of the clinical-trial-protocol skill (Anthropic's life-sciences repository) has Claude show when the primary endpoint is a mean or score change. It asks the user to confirm or provide the expected effect size, defined as the mean difference between groups, and the expected standard deviation, and to choose superiority or non-inferiority. Suggested values for the first two come from similar trials found in the skill's own Phase 1. The prompt's illustrative examples are "5 mmHg reduction expected" and "Standard deviation typically 15 mmHg".